**Q: Is server-side fallback generally available for every Claude model, or are there limits I should check first?**

It's in beta and covers a specific set of models. Server-side fallback has the API retry a refused request on another model and return one response. Its beta header is `server-side-fallback-2026-07-01`, and it's offered in beta on the Claude API and on Claude Models on Google Cloud (Anthropic managed).

Ten models are supported:

* Fable: `claude-fable-5-2`, `claude-fable-5-1`, `claude-fable-5`
* Mythos: `claude-mythos-5-2`, `claude-mythos-5-1`
* Opus: `claude-opus-5-6`, `claude-opus-5-5`, `claude-opus-5`
* Sonnet: `claude-sonnet-5-6`, `claude-sonnet-5-5`

Compare your exact model ID and platform with these lists before relying on the feature. It adds no charge of its own; each billed attempt uses the prices of the model that ran it.